A mobile-app developer lets users tap a stop button while Claude is answering. In his traces, those interrupted calls show small token numbers on one span, larger numbers on the span beneath it, and sometimes no numbers on the first span at all.

He is looking at two OpenTelemetry spans for the same Messages API request: one from the Anthropic SDK in his application, and one from the Claude API. The SDK span records the token counts that the response reports. When a request fails or is canceled, those counts can be lower than the ones on the API span, or they can be absent. The API span keeps its counts even after the application cancels. For stopped or failed calls, a gap in `gen_ai.usage.output_tokens` between the two spans is expected.